Rafael has been pasting his API key straight into notebook cells and wants a tidier start before trying history compression on a long-running agent.

The Claude Cookbook recipe on automatic context compaction (November 24, 2025), written for the Anthropic Python SDK 0.74.1 or later on Python 3.11 or higher, keeps the key in a `.env` file. He first installs the dependencies in the notebook:

```
%pip install -qU anthropic python-dotenv
```

The `.env` file holds one line:

```
ANTHROPIC_API_KEY=your_key_here
```

Then he loads the environment variables, picks the model and creates the client:

```python
from dotenv import load_dotenv
load_dotenv()

MODEL = "claude-sonnet-4-6"

import anthropic
client = anthropic.Anthropic()
```

Rafael replaces `your_key_here` with his own Anthropic API key. The recipe's examples run on `claude-sonnet-4-6`, and `load_dotenv()` comes before the client is created, so the key never appears in a cell.